**Why a platform's EFS transcripts may lack the system prompt and tool definitions**

Transcripts without the system prompt and tool definitions can result from where a platform put its storage. Suppose a company offers Claude to end customers on Amazon Bedrock with Enterprise Frontier Safeguards (EFS), holds the S3 bucket itself, and creates it in an AWS account separate from the one sending traffic. Those two parts can then be omitted from its transcripts. The placement to use for a platform-held bucket is the same AWS account that makes the Bedrock requests.